**Q: We run Claude Code through Bedrock. I still need to append `[1m]` to the model name to get the 1M context window on Opus 4.7, right?**

Not since October 1, 2026. Claude Code 2.1.287 changed Opus 4.7+ and Fable to use a 1M context window by default on Bedrock, Vertex, Foundry and the Claude apps gateway, with no `[1m]` suffix needed. The change named those models on those four platforms.

If you would rather stay at the 200K context window, set this:

```
CLAUDE_CODE_DISABLE_1M_CONTEXT=1
```

Run `claude --version` to confirm that your installation is at 2.1.287 or later.